# Symptom: 400 errors persist although the application code looks clean

**Situation.** A Python service moved from Claude Sonnet 4.5 to Claude Sonnet 5.6. The developer replaced `claude-sonnet-4-5` with `claude-sonnet-5-6`, which is the correct first step, and removed old settings. Messages API calls routed through an internal gateway still fail.

**Likely cause.** The gateway adapts requests by model ID. A framework or gateway release that doesn't recognize the new ID might send settings that Claude Sonnet 5.6 rejects.

**Isolate it.** Send a minimal request directly with the Python SDK:

```python
client = anthropic.Anthropic()

response = client.messages.create(
    model="claude-sonnet-5-6",
    max_tokens=4096,
    messages=[{"role": "user", "content": "Summarize this week's open bugs"}],
)
print(response.stop_reason)
```

If this succeeds, inspect what the gateway forwards.

**Settings to look for.** From Claude Sonnet 4.5 or Claude Sonnet 4 (whose steps also serve earlier models like Claude Sonnet 3.7), four things return errors: thinking budgets, sampling parameters (`temperature`, `top_p`, `top_k`), prefill (ending `messages` with an assistant turn) and forced tool use (tool choice `any` or `tool`). From Claude Sonnet 4.6, the changes are thinking budgets, sampling parameters and forced tool use.

**Fix.** Upgrade the gateway to a release that recognizes the Claude Sonnet 5.6 ID. If the model's SDK constant is missing, update to the latest SDK version.

**Expected, and not a fault.** After leaving any of these models, thinking is always on, even when the request omits it. The same text also produces about 30 percent more tokens, at a lower price per token.